Two models are involved when a Claude API response shows condensed reasoning. One does the thinking; a different one writes a summary that keeps the key ideas, and that summary never goes to the model that thought. An application shouldn't present the text as Claude's verbatim reasoning, and it shouldn't expect output tokens to match the text's length, because they are counted on the full thinking. This behavior comes from setting the thinking `display` value to `"summarized"`.